A kiosk app at a golf course throws "Unknown tool" whenever Claude asks for the forecast. The developer registered a Java class called `GetWeather` through the beta `addTool(GetWeather.class)` and compares incoming calls against the string `"GetWeather"`. The Anthropic Java SDK does not use the class name verbatim. It takes the simple name of the tool class, converts camel case to snake case, and lowercases every letter, so `GetWeather` turns into `get_weather`. That converted name is the one carried by Claude's tool calls, its requests to run your function, and it is what `toolUseBlock.name()` returns.

```java
if (!"get_weather".equals(toolUseBlock.name())) {
    throw new IllegalArgumentException("Unknown tool: " + toolUseBlock.name());
}
```

Changing the comparison string to `"get_weather"` fixes the kiosk. In this code, `toolUseBlock` is a `BetaToolUseBlock` taken from the content of Claude's `BetaMessage` response.